Does every helper have to run on the same model as the agent in charge? The developer of a photo-printing shop's order system asks this while planning a team of agents: one that plans and makes code changes, one that reviews them and one that writes tests.

They do not. In a multiagent session on Claude Managed Agents (beta), each agent runs in its own thread, a context-isolated event stream whose model, system prompt and tools come from that agent's own config. The `model` argument of each `client.beta.agents.create` call in the Python SDK is set independently, so a team can mix models:

- The engineering lead uses `model="claude-opus-5-6"`.
- The concurrency reviewer uses `model="claude-sonnet-5-6"`.
- The test writer uses `model="claude-sonnet-5-6"`.

If the shop later adds a step that pulls fields from many supplier documents, a fast document extractor can run on Claude Haiku 5.5 (`model="claude-haiku-5-5"`). The lead lists each of these agents by ID in its `multiagent` config.